A beekeeping supply shop runs an order-help agent, and its developer keeps one constant holding every opt-in flag, sent on each raw HTTP request. The shortcut worked until the agent gained stored memory, at which point some requests began to fail.

The agent runs on Claude Managed Agents, which is in beta and divides its beta headers by endpoint. Memory store endpoints take `agent-memory-2026-07-22`, which replaces the general header there. The other Managed Agents features, such as agents, environments and sessions, take `managed-agents-2026-04-01`. A memory store request carrying both headers is rejected with HTTP 400, so the shared constant has to become two values:

```
# memory store endpoints
anthropic-beta: agent-memory-2026-07-22

# other Managed Agents endpoints
anthropic-beta: managed-agents-2026-04-01
```

Attaching a memory store to a session is a session call, so it belongs in the second group.